Half of a bus operator's lost-property matcher runs on Azure VMs and half in pods on Azure Kubernetes Service (AKS). Comparing decoded Microsoft tokens from each half, the developer sees the same claim names but very different expiry times and suspects a misconfiguration.

The gap is normal for Workload Identity Federation (WIF) with Microsoft Entra ID. Managed identity tokens on the VMs carry up to 24 hours between `iat` (issued at) and `exp` (expiry). Tokens from the `client_credentials` exchange in Entra Workload Identity on AKS default to a random 60 to 90 minutes, which a tenant token-lifetime policy or Continuous Access Evaluation (CAE) can extend.

The difference matters for `max_jwt_lifetime_seconds` on the Anthropic federation issuer. The Claude Console wizard's `7500` covers the AKS default but is too short for managed identity tokens. `86400` covers both paths, though a leaked Entra token then stays exchangeable for longer.